Two agents help run a warehouse, each in its own container on the company's servers. One records that a supplier changed its part numbers. Seconds later the other still uses the old numbers, which never happened when both ran in Anthropic's cloud containers.

This is how Claude Managed Agents memory stores behave in self-hosted environments. Cloud sessions see one another's changes almost immediately. A self-hosted session works on a downloaded copy that the SDK worker, `EnvironmentWorker` (Python, TypeScript or Go), syncs on an interval, 15 seconds by default. A change reaches another running session only once both have synced: the writer uploads it and the reader pulls it down. That usually takes well under a minute.

The warehouse workflow should allow for the delay. A shorter interval (minimum 5 seconds, `memory_sync_interval` in Python) narrows the stale window and makes more memory-store requests.